An engineering instructor wants students to draw on shared diagrams inside her school's own meeting window, and her developer wonders whether the Windows-specific features ever go a step deeper.

Two of them do, says the navigation guide in the partner-built Zoom plugin from Anthropic's knowledge-work-plugins GitHub repository. In the Zoom Windows Meeting SDK's tree of singletons, most Windows-only controllers under `IMeetingService` are leaves, ending at Level 2. `IAnnotationController`, obtained with `GetAnnotationController()` and used for drawing and annotation on shared content, is one exception: it leads to `ICustomizedAnnotationController`, tagged for Custom UI. The other exception is `ICustomImmersiveController`, which leads to `ICustomImmersivePreLayoutHelper`.

For the instructor's custom window, the developer follows `IMeetingService` → `IAnnotationController` → `ICustomizedAnnotationController`. Both Level 3 children are leaves, so traversal stops there.